Approving every waiting tool call may look like the easy way to keep a Claude Managed Agents run moving, but an application must never answer `allow` across the board. With no person supervising, the correct response to a paused call is `deny`. Such pauses need code to answer them, and that job falls to the loop that consumes the session's streamed events. The setting that makes a call able to stop for approval is the `auto` permission policy, which a Go program can use with SDK version 1.72.0 or newer.